**HTTP `503` in Linked billing: retry one call, clean up after the other**

HTTP `503` from `GET /v1/user_profiles/{id}`, the status check in Linked billing (Claude Platform OAuth, a Beta Service), is handled by retrying with backoff. From `POST /v1/user_profiles/{id}/unlink` it means that the call might have ended only some connections. Send a revocation request to `auth.claude.com`, using the app's client authentication, for each `connection_id` stored before the failed call. This works at any time and leaves alone a connection that the customer made since. Repeating the unlink with backoff works within a day, but it also ends such a newer connection.